**Dots or brackets: how are Compliance API filters spelled?**

I keep guessing wrong on the Claude Compliance API. What's the naming pattern for date ranges, multi-value filters and paging?

**Answer:** There are three conventions and one exception:

- Range filters put a dot before the operator, as in `created_at.gte`.
- Array filters end in `[]`, as in `activity_types[]`.
- Pagination uses `after_id`, `before_id` or `page`, and which of them applies depends on the endpoint.

The exception is the Safety Cases API, whose range filters use brackets, as in `updated_at[gte]`. If one helper builds your query strings, it needs to handle both range styles. Confirm the names on each endpoint's reference page, because a parameter that the endpoint doesn't define returns a 400 `invalid_request_error`.